`multiagent`, the Claude Managed Agents (beta) field that lets an agent hand work to other agents, requires consistent inference geos. Inside it, `subagents` and `workflows` each have a `predefined_agents` list. The agent itself and every agent named in those lists must carry the same `inference_geo` pin, the `model` setting that accepts `"us"` or `"global"`. The only alternative is that none of them has a pin at all.